**Telling a caller whether another page of results exists**

A paginated search should report whether matches remain and where the next page begins. The `example_search_users` sample in the mcp-builder Node/TypeScript guide (anthropics/skills, v1 of `@modelcontextprotocol/sdk`) adds the current offset to the number of users returned and compares the total against that sum. Alongside `total`, `count`, `offset` and the user list, the result of the comparison is returned as `has_more`. The sum itself is left out on the last page and otherwise appears as `next_offset`.

```typescript
has_more: total > params.offset + users.length,
...(total > params.offset + users.length ? {
  next_offset: params.offset + users.length
} : {})
```